Next sprint, a craft-brewery directory wants Claude to read a brewery's website from a pasted link and draft its listing. The directory's backend uses Amazon Bedrock, and nobody has written any code yet.

This is the right moment to check availability. The matching Claude feature is the server-side web fetch tool, which is GA on the first-party Claude API, Claude Platform on AWS and Microsoft Foundry (basic `web_fetch_20250910` only when Hosted on Azure). It is not supported on Bedrock or Google Cloud Vertex AI.

When the chosen platform lacks a feature, whether that platform is Bedrock, Vertex AI, Foundry or Claude Platform on AWS, two routes remain: use the first-party Claude API surface, or take a different approach. Here the team can send listing requests to the first-party API, or stay on Bedrock and have its own code download the page, exposed to Claude through tool use, which is GA there.